The input class name determines the tool name in the beta tool runner of the Claude API's Java SDK. The tool runner is the helper that runs tools when Claude calls them, and an input class is the Java class that declares a tool's parameters. The SDK converts the class name to snake case, meaning lowercase words joined by underscores, so the class `CalculateSum` produces a tool named `calculate_sum`.

```java
@JsonClassDescription("Add two numbers together")
static class CalculateSum {   // tool name: calculate_sum
    public double a;
    public double b;
}
```